Order matters in how a traditional tool calling loop records a conversation with the Claude API: the assistant's turn goes into the history first, and the tool results follow it. A Python application using the Anthropic SDK stores the whole of `response.content`, with all its blocks, under the `assistant` role:

```python
messages.append({"role": "assistant", "content": response.content})
```

Once that message is in the list, the application executes the requested tools and appends their output. This sequence runs whenever `response.stop_reason` equals `"tool_use"`.